Where do the token counts appear among the events of a streamed Claude API response? They travel with the `stop_reason`, which records why the response stopped, in the message-level update event called `message_delta`. Code that consumes raw events, such as a Python loop over `client.messages.create()` with `stream=True`, can watch for that event type to track usage, since no final message is accumulated in that form.

```python
for event in client.messages.create(
    model="claude-opus-5-6",
    max_tokens=64000,
    messages=[{"role": "user", "content": "Define entropy"}],
    stream=True,
):
    if event.type == "message_delta":
        print(event)  # contains stop_reason and usage
```